`build-zoom-team-chat-app`, the Team Chat reference skill in the partner-built Zoom plugin for Claude, names four integration use cases for Zoom Team Chat: LLM-powered assistants, database queries, external API integration and file/image sharing. Its automation category holds four further items, namely scheduled messages, auto-responses, data collection and report generation. The skill sits in Anthropic's `knowledge-work-plugins` repository, and it also has categories for notifications and workflows.